Step 7 of the `tres-erp-rule-suggestions` skill in the TRES Finance plugin for Claude Code creates the approved ERP rules. Claude writes them to `data/<org_name>/rules.json`, then validates inline: every account UUID in that file is cross-referenced against `chart_of_accounts.txt`, any UUID not found is flagged, and rule names are checked for duplicates. Only after the user confirms does Claude apply each rule through the tres-finance MCP server, one call per rule:

```graphql
mutation { upsertRule(rule: $ruleInput) { status } }
```